**Anthropic PHP SDK 0.10.0**

Version 0.10.0 of the Anthropic PHP SDK (`anthropic-sdk-php`) came out on 2026-04-07 with two features. On the API side, it added support for the `claude-mythos-preview` model. For Vertex, it added support for the US multi-region endpoint. The SDK's Vertex client itself was older, dating from version 0.6.0 on 2026-02-19.